**Finishing a Claude Code install when physical memory is too low**

When a Linux server has too little RAM for the Claude Code installer to finish, disk space can act as overflow memory. The mechanism for this is swap, and a 2 GB swap file is the suggested setup. Run `sudo fallocate -l 2G /swapfile`, then `sudo chmod 600 /swapfile`, then `sudo mkswap /swapfile`, and finally `sudo swapon /swapfile`. Once the swap file is active, start the install over with `curl -fsSL https://claude.ai/install.sh | bash`.